**Q: Any real examples of tiny companies making money or getting work done with Claude? I'm talking a handful of people, not a big firm.**

Two founders gave examples during the first leg of Anthropic's Claude SMB Tour. Dan Ninerell, founder of Modern Classical Chefs in South Jersey, New Jersey, said: "I made $20,000 in the last month and a half using Claude to do these professional proposals." Bill Hood, co-founder of TruckingMBA in Chattanooga, Tennessee, a five-person company, said: "We tell it [Claude] what the end goal is. It goes and tests, and 90% of the time it gets it right." Both figures are the founders' own reports about their businesses.